The per-message `effort` beta (`mid-conversation-output-config-2026-07-01`), which reads effort from `output_config` on a system message, is narrowed differently by two platforms. Claude Platform on AWS leaves out the Claude Mythos models. Microsoft Foundry includes every model that supports the feature, yet Claude Opus 5.6 and the Fable and Mythos models get it only on Hosted on Anthropic deployments. That deployment restriction does not name Claude Opus 5, Opus 5.5, Sonnet 5.6, Sonnet 5.5 or Haiku 5.5.